A program coordinator at a community arts center leaves every week with pages of meeting notes and no clear list of who agreed to do what. She already writes those notes in Mem, the AI notebook, and she wants to know whether linking it to Claude suits this kind of work.

The Mem listing in the Claude Marketplace names her problem first among its suggested uses: synthesizing meeting notes and pulling action items from them. It goes on to suggest deep research, personal knowledge management (PKM), knowledge repository building, task management, prioritization, and content development. For the coordinator, several of these line up in sequence. With her Mem knowledge base connected, she can ask Claude to draw the action items out of the week's meeting notes, then use it for task management and prioritization, and later for content development when the center's newsletter is due.